**What's the dashboard demo in Anthropic's Cowork marketing webinar?**

It's a live reporting dashboard that a team opens instead of re-pulling numbers, and it has drill-downs by channel. The dashboard appears in "How Anthropic's marketing team uses Claude Cowork," an on-demand Anthropic webinar. Austin Lau from Anthropic's growth team demos it as one of three workflows that he runs every week in Claude Cowork. The other two are a scheduled morning briefing and a Google Ads search term audit.